An Agent Skill that relies on outside resources has a weakness unrelated to its author's intentions. Skills are packages of instructions and code that Claude uses when relevant, and even a trustworthy one can be compromised if its external dependencies change over time. Fetching data from external URLs is a particular risk, because the fetched content might contain malicious instructions. Whether a Skill can reach such URLs varies by surface: Skills have full network access in Claude Code, full, partial or no access on claude.ai depending on user or admin settings, and no network access on the Claude API.